# Debugging ladder: Claude Opus 5.6 misreads a utility meter photo (Python SDK)

This Messages API call sends a base64 JPEG and asks for the reading.

```python
import base64
import anthropic

with open("meter.jpg", "rb") as f:
    image_data = base64.b64encode(f.read()).decode()

client = anthropic.Anthropic()
message = client.messages.create(
    model="claude-opus-5-6",
    max_tokens=1024,
    messages=[
        {
            "role": "user",
            "content": [
                {
                    "type": "image",
                    "source": {
                        "type": "base64",
                        "media_type": "image/jpeg",
                        "data": image_data,
                    },
                },
                {"type": "text", "text": "Photo taken in March. What digits does the meter show?"},
            ],
        }
    ],
)
print(message)
```

The month appears in the prompt because Claude neither receives nor parses image metadata. When the digits come back wrong, work upward through three rungs.

**Rung 1: the image.** Open `meter.jpg` as it is sent, and confirm that it is clear, high in quality and the right way up.

- Rotated, low-quality and very small images (under 200 pixels) can cause errors or hallucinations.
- Blur and pixelation hurt results, and the digits need to be legible and not tiny.
- A crop made only to enlarge the digits should not remove key context such as the unit marking.
- A photo saved as JPEG by the phone and again by the backend has been through lossy compression twice. Lossy JPEG or WebP can cut latency through smaller requests, but repeated or heavy passes add artifacts that can obscure text and degrade performance.

**Rung 2: the prompt.** With a good image confirmed, apply prompt engineering techniques. For a photo of a wall of meters, remember that object counts are approximate and grow less dependable with many small items.

**Rung 3: escalation.** If the misreading continues, flag the output with thumbs up or down in claude.ai, or contact the support team.